**`--api-key-stdin` with a flag-based request body**

`--api-key-stdin` has the `ant` CLI read a Claude API key from standard input; its sibling `--auth-token-stdin` does the same for a bearer token. Each flag reads standard input to the end, leaving none for a request body. The body of that command must therefore be given with flags:

```bash
printf '%s' "$MY_KEY" | ant beta:agents create --api-key-stdin \
  --name "My Agent" \
  --model '{id: claude-opus-5-6}'
```

The example creates an agent, a beta resource.